**Q: Stepping away from my desk for a few hours while the eval runs. Is there a cheap way to check that conditions are healthy first?**

Send a canary. When you are hill-climbing a Claude-powered app (changing it, rerunning a fixed eval, repeating), a canary is one eval case run ahead of any pass that is unattended or expensive. Once it finishes, compare two things with the baseline run's profile: its errors and its latency. A case that behaves like the baseline clears the gate. A degraded one means you hold the round and don't launch the full pass. The check costs a single case, while a pass under bad conditions burns the whole round.